**Who approves a shutdown in a Claude Code agent team**

Shutting down a teammate takes two moves: the teammate is sent a `shutdown_request` message, and the teammate itself approves it. A session that isn't running as a teammate can't issue that approval. If one tries, Claude Code blocks the attempt, so no message goes out and nothing is shut down by it. The session that tried sees the refusal in its tool result, beginning `Only a teammate can approve a shutdown request, and this session is not running as one`.